Before connecting anything new, an operations manager at a software firm checks whether it will reach the systems her teams already use. Her support agents work in Zendesk, her account executives record calls in Gong, and her researchers send surveys through Qualtrics.

All three appear on the Enterpret listing in the Claude marketplace. According to that listing, Enterpret brings together feedback from 50+ sources. The ones it names are Zendesk, Intercom, Salesforce, Gong, the App Store, Google Play, G2 and Qualtrics, followed by "and more," so the named eight are examples within the larger count. For this manager, the practical step is to compare her own tool list with those names. Feedback gathered from these sources is what she would then analyze in Claude through Enterpret.